Buyers at a restaurant supply wholesaler use an assistant that compares vendors. It runs on Claude Opus 4.8 and has tools for querying past orders and vendor records, but it often works out a recommendation from what is already in the conversation and skips the query. The developer suspects a broken tool definition.

The pattern matches a known tendency of the model: Claude Opus 4.8 leans toward reasoning over calling tools, and in most cases that yields better results. When a product does need more lookups, the effort parameter is a useful lever. Effort trades capability against speed, cost and token spend across the levels `low`, `medium`, `high`, `xhigh` and `max`. Raising it increases how much Claude Opus 4.8 uses its tools, especially in knowledge work such as vendor analysis. The developer moves the setting up and compares the number of tool calls.